# Test plan: a client for Update Project Tags (Claude Admin API, beta)

This plan covers a client that calls `POST /projects/{claude_project_id}/tags` under `https://api.anthropic.com/v1/organizations/apps`, with beta header `ce-project-tags-2026-10-09`. In the request, each name in `tags` identifies a tag key, and the tag gives the project a value for that key. The test organization has a tag key whose `key` is `team`.

| Case | Input | Expected result |
| --- | --- | --- |
| Name case | `Team` as the name in `tags` | Doesn't match `team`, because names are compared exactly, case included |
| Value case | `Design` and `design` | Two different values |
| Unicode form | `é` as one code point, then as `e` plus a combining accent | Two different values |
| Length | A value of 256 characters, then one of 257 | Only the first meets the 1–256 character rule |
| Punctuation | `Sales, North region` | Valid, since spaces and commas are allowed |
| Edges | A value with a trailing space | Invalid, as is leading whitespace |
| Prefix | `ANTHROPIC:ops` | Invalid, because `anthropic:` can't begin a value in any letter case |
| Repeat | A value that the project already has | Succeeds and changes nothing, even if the value or its tag key is archived |
| Archived value | Set on a project that lacks it | Not allowed |
| Archived key | A new value for the project | Not allowed, and the key's list takes no additions either |
| Full project | A 17th tag | Over the limit of 16 tags after a request |

For the full-project case, make one of the 16 existing tags belong to an archived tag key. It still counts toward the limit. A follow-up test removes that tag, which the API permits for an archived key, and confirms that a slot is then free.